**I've always faked every tool in LLM tests because it's tidier. For a Claude agent whose tools I can run safely against a test instance, any reason to change?**

Yes. The preferred approach is to measure real outcomes through the real entry point (the function, endpoint or script that produces the output) whenever possible. If your tools run safely and reproducibly against a test instance, run them.

Stubbing, which means replacing a tool with a stand-in, is reserved for flows that can't be run safely or reproducibly. Two conditions qualify. One is that the tools have real-world side effects, such as sending emails, writing to databases or deleting files. The other is that they depend on live external state that has since changed. Stub those tools, and grade the model's tool calls and response text.